**The console step in a Vertex AI deployment of Claude for M365**

One step in connecting the Claude Office add-ins directly to Google Cloud Vertex AI takes place in the GCP Console: creating the Google OAuth client, which is not automatable via CLI. The client ID and secret that result are captured for the add-in manifest. Guidance through that step, enabling the Vertex AI API, manifest generation and Azure admin consent all come from the setup wizard of the `claude-for-msft-365-install` plugin, run inside Claude as `/claude-for-msft-365-install:setup`.